`Path does not exist: <path>` is the error Claude Code prints when `marketplace add` receives a local path with nothing at that location. A marketplace is a catalog that Claude Code installs plugins from. Relative paths resolve against the current directory, so a correctly spelled path can still point at the wrong place. Read the resolved path shown in the message first. Then either rerun the command from the directory the relative path starts from, or supply an absolute path to the marketplace directory.